`addTool` is a repeatable method of the `AgentCreateParams` builder in the Anthropic Java SDK. Each call contributes another tool entry to the agent being defined for Claude Managed Agents (beta). The agent below, on `claude-opus-5-6`, holds the agent toolset with both web tools off and an MCP toolset for a server named `github`.

```java
var agent = client.beta().agents().create(AgentCreateParams.builder()
    .name("GitHub Assistant")
    .model(BetaManagedAgentsModel.of("claude-opus-5-6"))
    .addMcpServer(BetaManagedAgentsUrlMcpServerParams.builder()
        .name("github")
        .url("https://api.githubcopilot.com/mcp/")
        .build())
    .addTool(BetaManagedAgentsAgentToolset20260401Params.builder()
        .addConfig(BetaManagedAgentsWebFetchToolConfigParams.builder().enabled(false).build())
        .addConfig(BetaManagedAgentsWebSearchToolConfigParams.builder().enabled(false).build())
        .build())
    .addTool(BetaManagedAgentsMcpToolsetParams.builder()
        .mcpServerName("github")
        .build())
    .build());
```